A survey-analysis product keeps its own counter table, adding a row each time a market-research client triggers a Claude call, just so the team can see who is active.

For customers linked through Claude Platform OAuth (beta), Anthropic offers two ways to see usage. People can open the User profiles page in the Claude Console at https://platform.claude.com/customers/user-profiles, which lists **Requests**, **Tokens** and **Your spend** for each user profile, the record the app's organization created to link a customer. Code can read usage from the back end, and that needs an Admin API credential.

A quick look at which clients are busy suits the Console page, whose figures refresh about once an hour. Feeding numbers into an internal dashboard is the job for the back end with the Admin API credential.